A field in U.S. state tax reference data may hold a value that is missing, uncited, unverified, pending-final, or not applicable. One plugin in the Claude marketplace says in its listing that it preserves the differences among those five cases and never silently substitutes zero for any of them. That claim is made for AdvisorWorld Reference Data, which covers state income, estate, and inheritance taxes.